**Q: My teammate says the standard Claude tool pairings are fixed recipes, so an agent can't be both a "research" agent and a "cite-then-fetch" agent. True?**

No. The common pairings of Anthropic-provided tools on the Claude API are starting points, and you can mix them to fit your task. The tools are designed to work together in a single `tools` array. Most pairings follow one idea: one tool gathers or discovers information, and another processes or acts on it. The research pattern uses web search plus code execution, and cite-then-fetch uses web search plus web fetch. An agent that needs both patterns can declare all three tools:

```json
{
  "tools": [
    { "type": "web_search_20260209", "name": "web_search" },
    { "type": "web_fetch_20260209", "name": "web_fetch" },
    { "type": "code_execution_20260521", "name": "code_execution" }
  ]
}
```